**Design note: staying on Anthropic-managed storage with Enterprise Data Controls**

*Context.* A team on Claude Platform runs a workspace on Anthropic-managed storage, the default, where Anthropic stores encrypted copies of prompts and responses. Its organization has accepted the terms for Enterprise Frontier Safeguards (EFS, the beta Zero Data Retention offering that needs the customer's own bucket) and Enterprise Data Controls. The team has not set up a bucket for this workspace, so the workspace is not on EFS.

*Available controls.* Enterprise Data Controls gives this workspace two settings to consider:

- **A customer-managed key.** The data is encrypted with a key that the organization holds in its own key management service, in place of an Anthropic-managed key.
- **Anthropic Human Review turned off.** This setting concerns who reviews Safety Cases, the flagged cases that Anthropic's automated safety monitoring finds.

*Effect on Access Transparency.* The key option can turn on Access Transparency, and so can turning off Anthropic Human Review. Both routes lead to it, so the team can weigh each setting on its own merits.

*If the team later adopts EFS.* Customer-managed keys are supported with EFS too, where using your own key is the recommended choice. Review is no longer a setting at that point, because Anthropic Human Review is always off under EFS. Anthropic sends Safety Cases to the organization, and the team takes on receiving each one, looking into it and responding. The Sealed Safety Data (encrypted prompts, responses and model reasoning) would go to a bucket in the organization's cloud account.